Someone who is close to a Claude usage limit, or who is keeping an eye on a spend limit, can still ask for help without making the situation worse. Neither limit is affected by a conversation with Fin, the AI support bot that Anthropic provides in its support messenger. A signed-in user starts that chat by opening the messenger and clicking "Send us a message."